**Editor's markup: a draft leadership slide built on Claude Code Analytics API data**

The draft argues for expanding Claude Code internally. The Claude Code Analytics API fits that purpose: it can back executive reports on development velocity, provide concrete ROI metrics, and export numbers for setting Claude Code beside other AI coding tools such as Copilot and Cursor. Three lines need changes before the slide ships.

> "All Claude Code use by our engineers."

Reword the claim. Some engineers sign in with Claude subscription plans, such as Pro or Max. Activity under a subscription sign-in, including Team and Enterprise, goes to the user's claude.ai organization and never reaches this API's responses. The slide should say that those sign-ins are excluded.

> "Edit acceptance: 11 percent."

Check the arithmetic. The underlying counts are 45 accepted and 5 rejected Edit tool proposals, and someone divided rejected by accepted. The formula is `accepted / (accepted + rejected)`, which yields 90 percent. Apply it to each tool type individually, so Edit, MultiEdit, Write and NotebookEdit each get their own rate.

> "Monday, 8 September, Pacific time."

Correct the label. The export used `starting_at=2025-09-08`, and that value means midnight UTC at the start of 8 September 2025. Dates in this API are UTC throughout, so the day on the slide began on Sunday evening for the Pacific office. Write "8 September (UTC)".